A retailer's engineering group is moving its product-description generator onto Claude Platform on AWS. The prototype used Claude Mythos 5.1 and kept processing in the US, and the lead wants to know which models offer the same location control after the move.

That control is data residency, set through `inference_geo`. On Claude Platform on AWS it is available for the Messages API and for Claude Managed Agents, on these models in both cases:

- Claude Fable 5.2, 5.1 and 5
- Claude Opus 5.6, 5.5, 5, 4.8, 4.7 and 4.6
- Claude Sonnet 5.6, 5.5, 5 and 4.6
- Claude Haiku 5.5

No Claude Mythos model appears among them, so Claude Mythos 5.1 is not a listed choice there. The group can pick a listed model, such as Claude Opus 5.6, and send `inference_geo: "us"` on each Messages API request to run inference only on US-based infrastructure.